**Four jobs that make an agent skills-compatible**

Finding skills, letting the model know they exist, bringing their content into context and making sure that content stays effective as time passes: these four jobs make up the lifecycle that a developer implements when adding Agent Skills support to an AI agent or development tool. The prerequisite for this work is familiarity with the format of `SKILL.md` files, their frontmatter fields and the conventions for skill directories, all of which are defined by the Agent Skills specification.